# Worked Example: Three Older Model IDs in One Pull Request

Suppose a pull request to the Claude Cookbooks repository (anthropics/claude-cookbooks) is reviewed with the repository's `model-check` command, which validates Claude model usage. Imagine that three older IDs appear in the listed files.

**First finding: `claude-sonnet-4-6`, with no explanation attached.** The command names this ID as an example of a superseded model, one that is still served while a newer model exists in its family. Its other examples are `claude-opus-5`, `claude-opus-4-8`, `claude-sonnet-5` and `claude-fable-5`. Claude reports the reference as superseded and recommends the latest model in the family. The suggestion uses a non-dated alias such as `claude-sonnet-5-5`, because the command forbids proposing dated IDs like `claude-sonnet-4-5-20250929`.

**Second finding: `claude-opus-4-8`, pinned and documented as the model behind recorded benchmark results.** This ID is superseded too, but the outcome changes. Recorded eval or benchmark results count as a documented reason for a pin, as do pricing tables and model-specific billing behaviour. Claude notes the pin and moves on without recommending an update.

**Third finding: `claude-opus-4-1`.** The command lists this ID among its examples of retired or deprecated models, alongside any `claude-3-*` ID, `claude-opus-4-0`, `claude-sonnet-4-0` and `claude-sonnet-4-5`. Claude marks it must-fix. The command's reasoning is that requests to a model in this group fail now or will fail once the retirement date has passed.

| ID | Kind | Result |
|---|---|---|
| `claude-sonnet-4-6` | Superseded | Update recommended |
| `claude-opus-4-8` | Superseded, documented pin | Pin noted |
| `claude-opus-4-1` | Retired or deprecated | Must-fix |